**`BetaFallbackState` in the Python, TypeScript, C#, and Go Claude SDKs**

`BetaFallbackState` is the state object used with the beta client-side refusal fallback middleware, which retries refused Create a Message requests. Each of these four SDKs creates it and passes it differently.

| SDK | Create | Pass |
| --- | --- | --- |
| Python | `BetaFallbackState()` | `with state:` |
| TypeScript | `new BetaFallbackState()` | `fallbackState` request option |
| C# | `BetaFallbackState.Create()` | `using (state.Use())` |
| Go | `&betafallback.BetaFallbackState{}` | `betafallback.WithBetaFallbackState(state)` |